**How a valid sign-in can end in the wrong account**

Sign in with Claude (beta) can authenticate a person correctly while the app still attaches the result to the wrong session or account. Four routes lead there.

**Relayed results.** A desktop app starts a sign-in, the developer's back end receives the callback, and the app polls for the outcome. The `state` value, which ties a callback to its request, matches, but it says nothing about who approved. An attacker can begin a sign-in, send the link to a victim, and be signed in as the victim after approval. The defense is to finish the sign-in on the device where it began.

**Portable callbacks and identifiers.** An app that waits for a result must never accept a pasted callback URL or a pasted code from the callback. Where the callback has no way to reach the starting device, as with a chatbot, sign-ins shouldn't be started at all. Nor should they start on a page that recognizes a chatbot's or app's user by something a person can forward, such as a token in the page's URL or a code that the chatbot or app issued.

**Planted sessions.** An attacker can trick a browser into logging in to the wrong account, for example through an emailed sign-in link. If the user then adds Claude to that account, their future sign-ins land there. Being logged in is therefore not enough reason to link, and this flow needs extra checks.

**Loose email matching.** For a new user, the app finds existing accounts by the ID token's `email` claim, ignoring case. Databases sometimes treat different addresses as equal, so the app's code has to compare each returned address with the claim before trusting it.